**`mountPath` when a session has several repositories**

`mountPath` is the setting that says where a GitHub repository is mounted in a Claude Managed Agents session (beta). Because one session may carry multiple repositories, every repository resource gets a `mountPath` of its own. A typical pairing looks like this:

- `https://github.com/org/frontend` has the `mountPath` `/workspace/frontend`.
- `https://github.com/org/backend` has the `mountPath` `/workspace/backend`.

In the Anthropic Java SDK the value is set with `.mountPath("/workspace/frontend")` on `BetaManagedAgentsGitHubRepositoryResourceParams.builder()`, one builder per repository.